**Does Claude Code build an index of my repo first?**

*Q: I'm about to point Claude Code at a pretty big monorepo. How long does the initial indexing take, and where does it keep the vector database of my code?*

There is no initial indexing step to wait for. Claude Code does not index your entire codebase, and it does not use a vector database to store information about your codebase either. What Claude Code has instead is a system prompt plus a set of tools for moving around your code on command. If it needs to learn something about your monorepo, it runs a search tool and reads the files it needs at that moment.